Of the forty repositories at a travel-itinerary startup, only one has GitHub Actions jobs that should call the Claude API, and the platform engineer wants the other thirty-nine shut out. The control is the federation rule in Workload Identity Federation (WIF), which matches the `sub` claim of GitHub's identity token before a short-lived Anthropic access token is issued. That claim encodes the repository and trigger context, beginning with `repo:<owner>/<repo>`.

To pin the rule to a single repository, set this in the rule's `match` block:

```json
"subject_prefix": "repo:your-org/your-repo:*"
```

Other repositories in the organization do not match this prefix. The wildcard does leave the trigger open, since the trailing segment of `sub` varies among `ref:...`, `environment:...` and `pull_request` events. Pair it with a `claims.ref` constraint, and use it only when the rule must match multiple event types from that repository.